# Help desk reply: "My plugin's name and description were cut short"

Thanks for the report about the plugin that our release pipeline published through the Plugins API in our Claude Enterprise organization. Nothing was corrupted. The shortened text came from your top-level `SKILL.md`.

Its frontmatter declares `commands`. Declaring plugin components under a manifest key like that one, or like `mcpServers`, makes the server merge parts of the file into the manifest, `.claude-plugin/plugin.json`. The declared keys go in, together with the frontmatter's `description`, `version` and `license`.

Your three observations follow from that merge:

1. **The display name ends mid-word.** The frontmatter `name` was used as `displayName`, and only its first 64 characters are kept.
2. **The description lost its final paragraph.** A `description` that the manifest takes from that `SKILL.md` is cut to its first 500 characters.
3. **The manifest has no `hooks`.** They are the exception to the merge and remain with the skill.

The fix is to set `displayName` and `description` in `plugin.json`, within 64 and 500 characters. Wherever both files set a value, `plugin.json` wins, which is also why your `version` matched the manifest and not the frontmatter.

Publish the change as a new version with `POST /v1/organizations/plugins/{plugin_id}/versions`. One caution applies to that step: if the upload ends in a `500`, a `503` or a lost response, it might have been stored anyway. Check the plugin's version history before sending it a second time. Reads such as that check are always safe to repeat after those failures.